Logs from a real-estate photo captioning service show a job briefly leaving its working state after a hiccup. The developer's handler reads the unfamiliar state as a crash and launches a duplicate job, so some listings end up captioned twice.

The state in those logs is `rescheduling`, one of the four session statuses in Claude Managed Agents. It means the session is being scheduled, or scheduled again, after a retryable error occurred, and that it is ready to be picked up by the orchestration system. In the lifecycle `rescheduling -> running <-> idle -> terminated`, the step after it is `running`, where the agent does work. The session has not ended, so the handler can keep following the same session instead of starting a second one. The status that marks an irreversible end is `terminated`.